An oversized request to the first-party Claude API never arrives at the API servers, because Cloudflare rejects it first. For example, a Messages API request above 128 MB is turned away this way. The caller sees status 413 with the error type `request_too_large`. To handle that status in an SDK, C# code catches `AnthropicContentTooLargeException` from `Anthropic.Exceptions`, Python code catches `anthropic.ContentTooLargeError`, and TypeScript code checks for `Anthropic.ContentTooLargeError`.